"Fighting financial crime with Claude Cowork" was one of the sessions at Code w/ Claude 2026. Its subject was leveraging Claude Cowork to optimize high-stakes workflows and to fight financial crime. The session has its own page on claude.com, and that page offers a recording for anyone who wants to watch the talk.